**If `--bare` skips my configuration, what can Claude still do, and how do I add back the pieces I need?**

In Claude Code's bare mode, Claude works with the Bash, file read, and file edit tools. You supply additional context explicitly through flags:

| What you want | Flag |
| - | - |
| Extra system prompt text | `--append-system-prompt` or `--append-system-prompt-file` |
| Settings | `--settings <file-or-json>` |
| MCP servers | `--mcp-config <file-or-json>` |
| Custom agents | `--agents <file-or-json>` |
| A plugin | `--plugin-dir <path>` or `--plugin-url <url>` |

Hooks are the piece these flags can't restore. A hook passed through `--settings`, or shipped in a plugin you load with a flag, still won't run in bare mode.